**My Claude Agent SDK app spawned a subagent, and the Agent tool result said `async_launched` with no report. I assumed these calls always block until the subagent finishes. Did something fail?**

Nothing failed. By default, a subagent that your main agent spawns runs in the background. The Agent tool, which Claude uses to invoke subagents, returns a result with `status: "async_launched"`, and the subagent's report arrives in a later turn. Blocking calls also exist. When Claude's next action needs the report, Claude waits, and the call blocks and returns `status: "completed"`. Code that inspects Agent tool results should expect either status. You can also ask for the wait in your prompt, for example "run the test-runner agent and wait for it".